With three possible explanations for a defect and time for only one check this shift, a quality engineer has to decide what to test first.

Claude for Manufacturing's root-cause-capa skill has Claude rank candidate causes by evidential strength and attach two tests to every candidate: one that would confirm it and one that would kill it. In the example from the skill's reference, where material hardness above nominal on lot LOT-77219 is the candidate, the confirming test is to hardness-test three retained parts from each of two lots. The killing test is parts from the other lot, LOT-77188, showing the same drift on re-measure.

These paired tests turn the ranked list into a plan. The engineer picks the cheapest discriminating test, meaning one that separates the candidates, instead of working the list from the top down.